**On-call runbook: Compliance API export job stops on a 400**

Use this entry when a job that exports from Claude Platform's Compliance API logs a 400 `invalid_request_error`. Resending the same request does not help. Find the symptom and apply its action.

**The project listing reports too many sessions.** On `GET /v1/compliance/apps/sessions/remote` (sessions that run in the cloud), the projects in `project_ids[]` may total at most 5,000 sessions. Shorten the project list. Alternatively, remove the filter and select sessions by `claude_project_id`, noting that a list without the filter lacks some sessions.

**The poller fails after a long pause.** If the job reuses a saved timestamp as its lower bound, the log may show:

```text
With order_by=updated_at, updated_at.gte or updated_at.gt must be within the last 30 days. To read older sessions, use order_by=created_at.
```

The first-page bound is more than 30 days old. Move it inside that window, and read older sessions by listing in the default order.

**A file request is rejected for its ID format.** The message starts with `Invalid claude_file_id format` or `Invalid claude_gen_file_id format`. First confirm that the endpoint suits the ID. If it does, the stored ID was truncated or altered, so fetch a clean copy from the response that originally supplied it.

**An oldest-first transcript read fails.** `GET /v1/compliance/apps/sessions/local/{session_id}/messages` (sessions on users' machines) returned `transcript_page_read_limit_exceeded` in `error.details.error_code`, and the request had no `order` or used `order=asc`. Do not retry it. Preserve the pages already fetched, flag the session as incomplete, and let the job finish the remaining export. Then pass the `request-id` response header to your Anthropic representative.